Converting a length in inches or centimeters into a value for PowerPoint slide XML takes one multiplication: inches by 914400, centimeters by 360000. A length of 7.5 inches, for example, becomes 6858000. The result is a count of EMUs, the unit PowerPoint OOXML uses for where an element sits and how large it is. Both factors are listed under Unit Conversions in the pitch-deck skill's PowerPoint XML reference, a file of the Pitch Agent plugin in the anthropics/financial-services repository.